# No side effects from stating the default thinking mode

Omit any thinking configuration from a request to `claude-haiku-5-5`, `claude-mythos-5-2` or another Claude model with preserved thinking, and the model thinks adaptively anyway. Spelling that mode out therefore leaves the rest of the request's behavior as it was. This matters when fixing the "bound to a different conversation" 400 error, since dropping invalid blocks on the Claude API requires the beta header `thinking-binding-controls-2026-08-01` plus a `thinking` parameter with `"type": "adaptive"`:

```json
{
  "thinking": {
    "type": "adaptive",
    "block_binding": {
      "prefix_mismatch_behavior": "drop_block"
    }
  }
}
```